**Q: Our Python script sets up dynamic workflows, and we're converting that agent to an `ant apply` file. Does the multiagent setting get renamed or restructured there?**

No, it keeps the same form. In Claude Managed Agents (beta), the `multiagent` block that you pass when creating an agent through the API goes in the YAML frontmatter of an `ant apply` agent file. This Python argument:

```python
multiagent={"type": "multiagent_20261001", "workflows": {"type": "enabled"}}
```

becomes this frontmatter entry:

```yaml
multiagent:
  type: multiagent_20261001
  workflows:
    type: enabled
```

Dynamic workflows let the agent write and start runs that spread many-piece work across agents. They default to enabled on the `multiagent_20261001` type, but write the setting out anyway. The agent's system prompt also needs a line saying when to start a run.